# Token Count API (`POST /v1/messages/count_tokens`)

The Token Count API is the Claude API endpoint `POST /v1/messages/count_tokens`, documented among the beta Messages endpoints. It takes the contents of a Message and counts how many tokens they contain. The count includes tools, images and documents in the request. The endpoint does this without creating the Message, so a developer learns the size of the input without having Claude generate a response to it.

```
POST /v1/messages/count_tokens
```